**Questions and answers about the Dx Devextreme plugin**

**Who makes Dx Devextreme, and where is it listed?**
DevExpress is the maker. The plugin appears in the Claude marketplace, where its categories are Engineering and Code.

**What does the Verified label on Dx Devextreme mean?**
Verified is the plugin's developer tier. It tells users that Anthropic has verified the identity of the developer behind the plugin.

**What is Dxdocs?**
Dxdocs is one of the items included in Dx Devextreme, alongside the DevExtreme skills. The address that it connects to is api.devexpress.com.

**Can the plugin help with a chat interface built on DevExtreme?**
Yes. The skill `devextreme-chat` helps developers use the DevExtreme Chat component, known as dxChat. It is meant for questions on subjects such as configuring Chat, rendering messages and managing users.

**Is there help for checkboxes?**
The skill `devextreme-checkbox` is devoted to dxCheckBox, the DevExtreme CheckBox component. Configuring a CheckBox and working with its value states are among the topics that it covers.

**Which of those two skills applies to a given request?**
The component decides it. A Vue developer asking how messages are rendered in dxChat is in the territory of `devextreme-chat`, and an Angular developer asking about the value states of dxCheckBox is in the territory of `devextreme-checkbox`. Both skills support Angular, React, Vue, jQuery and ASP.NET Core Controls.